**Worked example: from liabilities and equity to the balance check**

This walk-through follows one column, 2025E, down the lower half of the balance sheet template in the initiating-coverage skill. The skill is part of the equity-research plugin in Anthropic's anthropics/financial-services GitHub repository, and the template belongs to Step 6 of Task 2, Financial Modeling.

Start with current liabilities. Five rows are filled in: Accounts Payable, Accrued expenses, Deferred revenue, Current debt and Other current liabilities. Their subtotal goes on the line `Total Current Liab.`

Next come the non-current liabilities, which take three rows: Long-term debt, Deferred taxes and Other non-current. After their subtotal, `Total Non-Current Liab.`, the template shows Total Liabilities.

Equity has five components, and one of them is negative. Common stock, Additional paid-in capital, Retained earnings and Other equity appear as plain values, while Treasury stock is placed in parentheses:

```
EQUITY
  Common stock          XX
  Additional paid-in    XX
  Retained earnings     XX
  Treasury stock        (XX)
  Other equity          XX
TOTAL EQUITY            XX

TOTAL LIAB + EQUITY     XX

BALANCE CHECK           OK
```

The last row tests the column. Total Assets must equal Total Liabilities + Equity, and the rule holds for each year separately. The template shows OK in this row for every year. If 2025E does not balance, the skill tells Claude to flag the imbalance in red. In the skill's color coding, red text marks errors or flags that should be resolved.